**Choosing exactly which block carries the cache marker**

Automatic prompt caching in the Claude API targets the last cacheable block of a request. A developer who needs finer control moves `cache_control` off the top level and writes it into the chosen content block. This technique is manual cache control; the Python SDK call below applies it to the system prompt.

```python
response = client.messages.create(
    model="claude-opus-5-6",
    max_tokens=16000,
    system=[{
        "type": "text",
        "text": "You are an expert on this large document...",
        "cache_control": {"type": "ephemeral"}
    }],
    messages=[{"role": "user", "content": "Summarize the key points"}]
)
```